**Q: A colleague registered our Cloud Storage bucket by API and handed me the Terraform part. What do I click in the Claude Console?**

For customer-owned storage in Enterprise Frontier Safeguards (beta), the setup file for an API-registered Google Cloud bucket comes from the Console:

1. Open the **Data retention** page and select **Organization** at the top. Confirm that you're in the same Anthropic organization that registered the bucket.
2. Click **Finish setup** beside that bucket.
3. Select **Terraform** and enter your Google Cloud project's ID.
4. Download `customer-bucket-setup-gcs.tf` to an empty folder.

Run the setup commands from that folder. The dialog displays the two `terraform` commands already filled in with your own values.